After cloning a teammate's branch, Bilal can't tell whether his editor has picked up the new dice-rolling instructions. His workaround so far is to ask the agent for rolls and guess from its replies.

There is a direct check. The instructions are an Agent Skill, a folder containing a `SKILL.md` file, and VS Code with GitHub Copilot can list the skills that are available. Bilal opens the Copilot Chat panel, selects **Agent** mode from the mode dropdown at the bottom of the panel, and types:

```
/skills
```

If `roll-dice` appears in the list, VS Code has found it. If it is missing, he checks the file's location. VS Code looks in `.agents/skills/` by default, so the file should be at `.agents/skills/roll-dice/SKILL.md` relative to the project root.